Distressed assets, risk scores and loan maturity are the topics in the names of three tools that a real estate plugin brings to Claude. They are called `find_distressed_assets`, `calculate_risk_scores` and `loan_maturity_analysis`. These risk and loan tools are part of Yardi Matrix, a plugin whose Claude marketplace page says it is designed for analysts, investors and asset managers.